On a device configured only by the local configuration file, an administrator of Claude Desktop on third-party (3P) can switch on Claude Code's sandbox and allow it no host by writing an empty egress allowlist. The device's user is able to edit that file, so only a managed source keeps the value out of the user's hands. The key name depends on the version: 19.28495.0 and later read `allowedEgressHosts`, and earlier versions ignore it and need the older name.

```json
"coworkEgressAllowedHosts": []
```